The Version Support Policy in the Zoom plugin's SDK Upgrade Guide describes three levels of support for Zoom SDK releases. The latest version gets full support. The previous major version receives security fixes only. Older versions have no support, and an upgrade is recommended for them. The guide is a reference file covering the Zoom Meeting SDK and Video SDK, inside the partner-built Zoom plugin in Anthropic's knowledge-work-plugins repository.